**Q: Which tools does `/revise-claude-md` ask for? I assume Bash is on the list.**

Bash is not on the list. The `/revise-claude-md` command in the claude-md-management plugin, from Anthropic's claude-plugins-official repository, declares three tools in its frontmatter, the block of settings between `---` lines at the top of the command file:

```
---
description: Update CLAUDE.md with learnings from this session
allowed-tools: Read, Edit, Glob
---
```

The `allowed-tools` value names Read, Edit and Glob, and nothing else. The command's instructions do include a `find` shell command for locating CLAUDE.md files, but Bash does not appear in the declared `allowed-tools` line.